With an API key and a new secret key copied from Amplitude, Sofia, an admin at a travel-booking firm, is looking at an empty Claude Tag bundle, which applies nowhere until she adds places. Her company signs in at `app.eu.amplitude.com`.

Under **What's in it** she clicks **Add**, selects **Connector**, and selects **Amplitude**. She leaves **Paste an API key** selected and clicks **Continue to Amplitude**. With **Use an API token** selected, she fills in three fields:

- **Claude's API key**: the project's API key
- **Claude's secret key**: the secret key generated for this connector
- **Allowed websites**: preset to `amplitude.com`

Her sign-in address means Amplitude hosts the data in its EU data center, so she replaces the host with `analytics.eu.amplitude.com`. Clicking **Connect** saves the connector. The credential works with every HTTP method until she restricts it to `GET`.